When a field on an account statement, export, or screenshot is unreadable, Claude for Financial Advisors has it marked instead of filled with a guess. This rule applies to the normalized record of accounts and holdings that comes back from reading one such document. The component that does the reading in this Claude Cowork plugin for advisors is statement-extract.